**Three weeks of logs, and Claude hasn't sent my room-booking tool a bad argument once. Can I delete the checks and call the function directly?**

Keep them. With tool use on the Claude API, Claude generates the input for each tool call and your application runs the tool, and the rule for that step has no exception for a good track record: always validate tool inputs before execution. Clean logs describe the calls you have already seen, and the next input is generated fresh.

For a booking tool, validation could mean confirming that the required fields are present, that the room exists, and that the end time comes after the start time. When a check fails, skip the booking and return an informative error message, such as "End time is earlier than start time," so that Claude can adapt.